A library consortium's overdue-notice deployment applies cleanly from one developer's laptop but is refused on a build machine whose CLI was installed long ago. Nobody has edited, paused or resumed it.

An outdated CLI is the likely cause. Some older versions of `ant apply`, the command that syncs repository files with Claude API resources, read the `async_tools` field in the deployment response as an edit and refuse to continue. Updating the build machine to CLI version 2.18.0 or later avoids this false alarm.

Refusals can still occur after the update for a real reason. From 2.18.0 on, `ant apply` refuses a deployment that was paused or unpaused since its last apply, even when the server paused it after a failed run. Each time, the team checks that nobody made other changes to its resources, then passes `--force` for that apply only.